**Q: If a PreModelSwitch hook in Claude Code hangs, the model switch goes through once the hook times out, right?**

No, a timeout blocks the switch. A PreModelSwitch hook has to approve a requested model change, and one that hasn't answered by the end of its timeout stops it. Claude Code reports that the switch was blocked, with this reason after the colon:

```text
PreModelSwitch hook <name> did not respond before its timeout
```

The session carries on with its current model. The `<name>` part identifies which hook to look at. If the hook's command is hanging, fix the command. If it needs more time, raise that hook's `timeout` value. After either change, request the model switch again.